# Testing coding agent controls before a company-wide rollout

Nadia, a VP of engineering with several hundred developers, is unsure whether to roll out Claude Code with full security controls all at once. Anthropic's "The enterprise guide to securing coding agents" recommends starting smaller, with a pilot on one repository.

The reason comes from how the guide frames its controls. Permission rules, hooks, sandboxing and central settings work as layers, and each layer covers what the others miss. A single-repository pilot shows how those layers hold up in the organization's own environment before the rollout widens. Anthropic's claim is that, done right, the framework speeds up a team's work with coding agents and does not slow it down.